**Payer, person and proof: three details of a customer-billed request**

A request that an operator bills to a customer through Linked billing (beta, Claude API) raises three questions: which organization pays, which person caused the request, and where the payer is recorded.

*The payer.* An operator may keep a user profile for every person in its product, several of whom work for one customer. Each Claude organization can be linked by a single profile only, so Anthropic recommends creating an additional profile that represents the customer's organization and linking that. Customer-paid requests carry its ID. Requests the operator pays for can go on using the person's own profile ID.

*The person.* The organization's profile ID does not say who was at the keyboard. To tell Anthropic that as well, send an opaque ID in `metadata.user_id`. A name, email address or phone number must never go there.

*The proof.* A billed request that succeeds returns a normal response with nothing about who paid. The operator therefore logs every request sent with `bill_to: "user_profile"`.

This Python SDK example covers all three:

```python
import logging
import anthropic

log = logging.getLogger("billing")
client = anthropic.Anthropic()

org_profile = "uprof_01HV9Z"  # the linked organization profile
person = "u-7f3a91"           # opaque ID from the operator's system

log.info("bill_to=user_profile profile=%s person=%s", org_profile, person)
message = client.beta.messages.create(
    model="claude-opus-5-6",
    max_tokens=1024,
    messages=[{"role": "user", "content": "Hello, Claude"}],
    betas=["user-profiles-billing-2026-10-01"],
    user_profile_id=org_profile,
    billing_policy={"type": "billing_policy", "bill_to": "user_profile"},
    metadata={"user_id": person},
)
```

The beta header `user-profiles-billing-2026-10-01` is present because the request sends `billing_policy`. Only such requests need it.